**Q: I've looked all through our settings and can't find any way to join the Development Partner Program. We have a zero data retention agreement with Anthropic, if that matters.**

It does matter, and it explains what you're seeing. Accounts on Anthropic's zero data retention agreement are not eligible for the Development Partner Program, the optional program in which organizations share their Claude Code sessions so that Anthropic can improve its services and train its models. Because such accounts are ineligible, the option to join doesn't appear in their settings. An eligible account on prepaid billing would find a Development Partner Program section with a "Join" button under Settings > Privacy controls in Claude Console, but an account with zero data retention won't see that option.